Anthropic's daily check of customer-owned storage (a customer's own bucket used with Enterprise Frontier Safeguards, in beta) can end inconclusively. In that case the bucket's status and its last-checked time stay unchanged, even if the bucket has stopped working. The **Draining** status, which marks a bucket that a workspace once used and none uses now, also persists through a failure: a **Draining** bucket that fails the check is still shown as **Draining**.